**Q: What have developers used the Claude Agent SDK for besides writing software?**

The Claude Agent SDK cookbook README says that after the release of the Claude Agent SDK and its GitHub integration, developers began using it for tasks far beyond coding. It names five kinds of agent:

- Research agents, which gather and synthesize information across multiple sources.
- Data analysis agents, which explore datasets and generate insights.
- Workflow automation agents, which handle repetitive business processes.
- Monitoring and observability agents, which watch systems and respond to issues.
- Content generation agents, which create and refine various types of content.

From this pattern the README concludes that the SDK had inadvertently become an effective framework for building agents.